`Amount` is the field inside `MaxListCost` that states the size of a Claude Managed Agents (beta) session budget. It is a string, and its unit is cents, not dollars. Paired with `Currency = "USD"`, the value `"2500"` stands for $25.00, while `"500"` stands for $5. In the Anthropic C# SDK the budget is passed to `client.Beta.Sessions.Create`, and it can't be added to the session afterwards.

```csharp
// $5.00
Budget = new() { MaxListCost = new() { Amount = "500", Currency = "USD" } },
```